`--since` sets a different time window for each log check of a Claude Enterprise MCP tunnel. The connection check omits it. The tool-call test reads 2 minutes of `mcp-proxy` and must run within 2 minutes of the call. Failure tracing reads 15 minutes of both `tunnel-client` and `mcp-proxy`. The `kubectl logs` commands write `--since=2m` or `--since=15m`, while the `docker compose logs` commands write `--since 2m` or `--since 15m`. Research preview tunnels need release 3.0.0 or later.

```bash
kubectl -n mcp-tunnel logs -l app.kubernetes.io/component=gateway \
  -c mcp-proxy --prefix --tail=-1 --since=2m | grep "request completed"
docker compose logs --since 2m mcp-proxy | grep "request completed"
```